Some Model Context Protocol (MCP) servers use a public OAuth client, which comes with no secret. When adding such an HTTP or SSE server to Claude Code, there is nothing to enter at the masked secret prompt, so leave off `--client-secret`. The one credential flag that `claude mcp add` needs in this case is `--client-id`:

```bash
claude mcp add --transport http --client-id your-client-id my-server https://mcp.example.com/mcp
```